**Q: I moved my counter into `$.state` in my Claude Code mod. I was told every data change needs `$.ui.invalidate('ui.render')` afterwards. Still true?**

Not for values in `$.state`, the mod's session-length reactive state. The invalidate call is needed for data such as plain module variables, whose changes Claude Code can't detect. With `$.state`, the write itself triggers the redraw: each render site (a pane, the band, or another place your mod draws) whose `ui.render` hook reads that value gets drawn again whenever you write it. You can drop the invalidate call for the counter, and keep it only for drawn data that still lives outside `$.state`.